A researcher scores a travel-booking agent and deducts points for every extra step, wrong tool call and slow finish. She notices that the configuration near the top of her table barely attempts the bookings at all.

The eval-audit-and-sweep skill, part of the "Picking the Right Model" workshop in Anthropic's cwc-workshops repository, warns about this in its audit checklist. When a grader awards partial credit or applies penalties for extra steps, wrong tool calls or slow completion, the weights should not make a degenerate policy optimal, that is, a strategy that scores well without solving the task. If the penalties for trying and stumbling outweigh the reward for eventually succeeding, "do nothing" becomes the highest-scoring strategy. To apply the check, she compares the score of a run that fumbles and then succeeds with the score of a run that never acts, and adjusts the weights if inaction wins.